Trimming a config file felt harmless. A developer of a sailing-weather briefing agent kept the lines in his secrets file that looked like passwords and keys, and he deleted the one that held a plain name. Now the local stack refuses to start.

The deleted line was `CMA_PG_USER`. The Docker Compose stack for self-hosted Claude Managed Agents includes a PostgreSQL database, and this variable names that database's role. It isn't a generated secret, but it is required: the stack doesn't start without it.

He restores the line in the `.env` file that sits beside `docker-compose.yml`, using the value from the quickstart:

```bash
CMA_PG_USER=cma_server
```

It goes alongside `CMA_PG_PASSWORD`, the generated database password. With both present, he runs `docker compose up --build -d` again from the release archive's `compose` directory.